To turn a plan outline into a structured document, Claude needs to know which block type holds which content. Bold fields go in `labeled` blocks, while three items go in `from_shared` blocks: the standard, the misconceptions and the exit ticket. The larger structure follows the outline's headings, so a heading such as `## Tier Design` yields one entry in the document's `sections`, with its body supplying the blocks. This mapping defines the social studies teacher plan, `id: teacher_plan`, in Anthropic's `k12-lesson-differentiation` skill.